**The `.enable-security-scan` example script**

The example script for Temporarily Active Hooks, a Claude Code hook pattern in the plugin-dev hook-development reference, uses `.enable-security-scan` under `$CLAUDE_PROJECT_DIR` as its flag file. Without that file it makes a quick exit. With it, the script captures the hook input using `input=$(cat)`, pulls out the path with `jq -r '.tool_input.file_path'`, and hands the path to an example command called `security-scanner`.

```bash
#!/bin/bash
FLAG_FILE="$CLAUDE_PROJECT_DIR/.enable-security-scan"

if [ ! -f "$FLAG_FILE" ]; then
  exit 0
fi

input=$(cat)
file_path=$(echo "$input" | jq -r '.tool_input.file_path')

security-scanner "$file_path"
```